**Why a gateway session in Claude Code can't search the web server-side**

From a developer's machine, the provider behind a Claude apps gateway is hidden: Claude Code talks to the self-hosted gateway, and the gateway picks where the request goes. With no view of that provider, the CLI has no way to confirm web search support. It responds by turning the capability off for the whole gateway session, and the feature that gets disabled is WebSearch.